Five questions need two tool calls when the tool accepts no more than four at a time. That is why the code-modernization plugin's `modernize-preflight` command has Claude send the first four of its Check 0 questions together and the fifth separately. The command requires a pop-up, not chat text, and the tool that provides it is AskUserQuestion. A person may pick an option, choose "Don't know", or type a reply. The remaining preflight checks do not depend on these answers, so Claude is told to carry on with them while the pop-up stays open.